After enabling single sign-on for a Claude Team, Enterprise or Console organization, administrators still have to decide how people join the organization. That choice is made in the Organization and access settings, under User provisioning. An organization that wants to keep adding and removing members directly in its Claude or Console settings needs no change, because that behavior is the default mode, named "Invite only."